# Compose, Helm, or your own setup: which protections come built in

Self-hosted Claude Managed Agents can run from the Docker Compose stack, from the server Helm chart, or some other way that you arrange. The choice changes how much network protection you must add.

| Concern | Compose stack | Server Helm chart | Any other way |
| --- | --- | --- | --- |
| Egress gateway listener, port 8410 | Only the gateway can reach it | Only the gateway can reach it | You restrict it to the gateway |
| Metrics endpoint, port 9464 | Off until enabled | When enabled, open on every server pod | Off until enabled |

**Port 8410.** The egress gateway is an optional proxy that sits between sandboxes and the internet. Its listener on the server is off until you enable it, then binds every interface by default and asks for the gateway's key. Traffic is plain HTTP, and the answers include stored credential values.

**Port 9464.** The Prometheus endpoint checks no credential. With the following variable and no address set, it binds `localhost:9464`:

```
OTEL_METRICS_EXPORTER=prometheus
```

Turned on through the Helm chart, it answers anything that has a route to a pod's address, unless a NetworkPolicy blocks the traffic.

**Port 8400 under Compose.** The stack publishes this API port on the Docker host's `127.0.0.1`. Use Docker Engine 28.3.3 or later, because some earlier releases let machines on the local network reach a loopback-published port. `CMA_PUBLISH_ADDRESS` in `.env` selects another address.

**Sandboxes.** The getting-started and Kubernetes stacks run each session in its own sandbox and keep the environment key outside it. A custom setup should copy both rules, since that key reads events and posts tool results in all sessions of its environment.